Where the agent-token signing key lives determines which setting a self-hosted Claude Managed Agents server needs, and the server takes the key from one place only. With a key in `aws_kms`, put that value in `agent_identity.kms_key.provider` and the key's ARN in the required `agent_identity.kms_key.key`. With `gcp_kms`, the same field takes the resource name of a single key version. A PEM private key stored in your secret manager is referenced by its secret name, minus `secret_store.prefix`, in `agent_identity.key_secret`. A PEM private key in a file is referenced by path in `agent_identity.key_file`.